During a trial run, an agent reorganizing a brewery's batch logs finished most commands instantly, had one refused outright, and then stopped on another. The developer suspected a bug and started drafting a retry wrapper.

All three results are expected when a Claude Managed Agents toolset uses the `auto` permission policy:

```yaml
default_config:
  permission_policy: {type: auto}
```

With `auto`, the server weighs every tool call. A call it considers safe goes ahead. A high-risk call is denied. A call it cannot judge is paused. This is the recommended `default_config` for the prebuilt toolset, `agent_toolset_20260401`. Since `auto` lets safe-looking calls run without review, any tool that the head brewer must check first should be given `always_ask` instead.